**Four mistaken beliefs about `budget_tokens` on the Claude API**

The Claude API has two thinking modes. Extended thinking uses `thinking.type` `"enabled"` with `budget_tokens`. Adaptive thinking uses `thinking.type` `"adaptive"` and takes its depth from `output_config.effort`.

**"A token budget is the normal way to control thinking."** The `budget_tokens` parameter is part of extended thinking, which is a deprecated setting kept for earlier Claude models. It fixes the amount of thinking budget Claude gets, and its intended place is wherever adaptive thinking is unavailable.

**"Deprecated means I should delete it from every request today."** Two models have no other thinking mode: Claude Haiku 4.5 and Claude Opus 4.5. Calls to them should go on sending `budget_tokens` until the application switches to a model that offers adaptive thinking. Claude Opus 4.5 is also deprecated as a model, which is a separate matter from the status of the setting.

**"If adaptive thinking disappoints on a newer model, I can put the budget back."** That option is gone on Claude 4.7 and later models. Claude Opus 5.6, for instance, answers a request containing `"enabled"` with a 400 error, so an application on that model has no route to a fixed budget.

**"Only the migration breaks the cache; going back is free."** On Claude Opus 4.6 and Claude Sonnet 4.6, which accept both modes, the direction makes no difference. Thinking settings count as part of the cached prompt, so the request after a change from budget to adaptive misses the prompt cache, and so does the request after a change from adaptive to budget.